**Q: The procure-to-pay template in Anthropic's finance plugin mentions a "three-way match." I assumed that means checking the invoice against the payment and the bank statement. Is that right?**

No, those are not the three documents. In the sox-testing skill of the finance plugin in Anthropic's knowledge-work-plugins repository, the three-way match compares the purchase order (PO), the receipt and the invoice. The template step reads "Confirm three-way match (PO, receipt, invoice)". Payments are handled by separate steps in the same Procure to Pay template: one verifies payment approval and segregation of duties, and another tests duplicate payment prevention controls.